Subtitle-localization software from a small studio is about to be deployed on both Google Cloud and Microsoft Foundry. The developer has started a helper function that rewrites model names per cloud, guessing that each one needs its own prefix.

For these platforms the helper has nothing to rewrite. Claude Fable 5.2 is `claude-fable-5-2` in all three places:

- Claude Models on Google Cloud (Anthropic managed)
- Claude Models on Google Cloud (Google managed)
- Claude in Microsoft Foundry

Claude Mythos 5.2 follows the same pattern as `claude-mythos-5-2`, but only organizations verified through Anthropic's verification programs can use it. In Microsoft Foundry, both models run on Anthropic infrastructure.

One Foundry feature does use another name. Fast mode for Claude Fable 5.2, available there for deployments hosted on Anthropic, has its own model ID, `claude-fable-5-2-fast`.